A creator who wants to know who the Claude Academy course "AI Fluency for Creative Work" is for, and what it will and won't do, finds the answer in its opening lesson. There, a video of 5 minutes frames the moment creators are in and sets the stance of starting with no AI use. By the end, learners can recognize that stance and name the concerns the course addresses. The lesson is titled "Welcome to AI Fluency for Creative Work."